A user's ID, email address, IP address and user agent land in four Open Cybersecurity Schema Framework (OCSF) 1.6.0 attributes when an Anthropic Compliance API Security posture activity is mapped. `actor.user.uid` takes `actor.user_id`, `actor.user.email_addr` takes `actor.email_address`, `src_endpoint.ip` takes `actor.ip_address`, and `http_request.user_agent` takes `actor.user_agent`. These four apply only to a `user_actor`. A service is recorded by filling `actor.app_name` from `actor.service`, which is done only for a `system_actor`.